`client.beta.agents.create` creates an agent in Claude Managed Agents from the Anthropic Python SDK's beta surface. It takes `name`, `model`, `system` and `tools`, plus an optional `metadata` dict. A custom tool in `tools` is a dict with `type` set to `"custom"`, a `name`, a `description` and an `input_schema` object listing `properties` and `required`.

```python
agent = client.beta.agents.create(
    name="cookbook-mongodb-notes",
    model="claude-haiku-5-5",
    system="You answer questions about the user's notes.",
    tools=[
        {
            "type": "custom",
            "name": "find_notes",
            "description": "Return stored notes, optionally filtered by tag (e.g. 'todo', 'idea').",
            "input_schema": {
                "type": "object",
                "properties": {"tag": {"type": "string", "description": "optional tag filter"}},
                "required": [],
            },
        },
    ],
)
```